From her laptop, analyst Fatima runs a Python script that calls `list_sessions()` to tidy up conversations created by agents on remote workers. None of those conversations appear.

In the Python Claude Agent SDK, standalone functions such as `list_sessions()` read local session files. The workers' transcripts are in a `SessionStore`, an adapter that mirrors sessions to a shared backend. To reach them, Fatima uses the store-backed functions, each of which takes the store as an argument.

For reading:

- `list_sessions_from_store()`
- `get_session_info_from_store()`
- `get_session_messages_from_store()`
- `list_subagents_from_store()`
- `get_subagent_messages_from_store()`

For changing sessions:

- `rename_session_via_store()`
- `tag_session_via_store()`
- `delete_session_via_store()`
- `fork_session_via_store()`

Her script should call `list_sessions_from_store()` with an adapter for the workers' backend, then tag or delete sessions with the matching `_via_store` function.